**I'm new to this. What actually happens when a scheduled run of my Claude agent uses up its budget?**

The session pauses. In Claude Managed Agents (beta), a scheduled deployment starts a session for each run, and if the deployment has a `budget`, that session receives a copy of the cap. From there it behaves like any other budgeted session: once its own list cost reaches the cap, it pauses with `budget_reached`.

The word "own" matters here. Only that session's list cost counts against the cap, so spending by earlier runs of the same deployment doesn't bring it closer to the limit. With a cap of `"500"`, which is $5 because amounts are in cents, each session has its own $5 limit.